When a product launch wraps up, a cosmetics brand wants its copywriters taken off the launch team. The developer hesitates, worried that the call will also cost them their place in the company's Claude Enterprise organization.

It won't. In the Admin API, `DELETE /v1/organizations/rbac_groups/{rbac_group_id}/members/{user_id}` ends one person's membership in one group, and that person remains a member of their organization. The Enterprise Admin API key must carry the `write:rbac_groups` scope. A successful call is confirmed like this:

```json
{
  "rbac_group_id": "rbac_group_01UvWxYzAbCdEfGhIjKlMn",
  "user_id": "user_01AbCdEfGhIjKlMnOpQrSt",
  "type": "rbac_group_member_deleted"
}
```

The cleanup script should expect two errors. A 404 comes back when the user is not in that group. A 400 comes back for a `scim` group, meaning one provisioned by the identity provider, where membership has to be changed in that provider.